`{"type": "enabled"}` is the `async_tools` value that makes a Claude Managed Agents (beta) scheduled deployment run its sessions with async tools. You can set the field on create or on update; Java and PHP call it `asyncTools`, while C# and Go call it `AsyncTools`. Async tools can add runtime and token costs to each run. The off value is `{"type": "disabled"}`, and a request that sends `null` for the field is rejected with a 400 error.